Your application, not Anthropic, executes the custom tools of a Claude Managed Agents agent, which makes it responsible for honoring each call's permission outcome. Before running anything for an `agent.custom_tool_use` event, check `evaluated_permission` and proceed only when the call is allowed; the output goes back in `user.custom_tool_result`. If a custom tool was defined with no permission policy, its calls reach you marked `allow`, since the policy that custom tools get by default is `always_allow`.